**I'm designing a parser before making any calls. What shape comes back when cost is grouped by `tags.claude_apps[cost_code]`?**

Expect one row per tag value that has usage or cost, and one additional row for usage that has no value. Each row's `group` field holds its value, nested like this:

```json
{ "tags": { "claude_apps": { "cost_code": "CC-4410" } } }
```

Your parser should treat amounts as cents, not dollars, and should handle the row without a value. This grouping in the Usage and Cost Analytics API covers claude.ai projects along with tagged chats and Claude Code and Cowork sessions, and it is in beta for eligible Claude Enterprise organizations.